Dividing a portfolio company's net debt by its EBITDA for the last twelve months gives a figure written as Net Debt / LTM EBITDA. That formula is the definition of the leverage ratio in portfolio-monitoring, the skill in the GitHub repository anthropics/financial-services that tracks portfolio company performance against plan, where the ratio appears among the financial KPIs.